Organization settings > Claude Design is where an Owner turns on standalone Claude Design (claude.ai/design) for an organization. While it's off, nobody can open the standalone version, move its projects to Claude, or download them. It can end up off after an organization upgrades from a Team plan to an Enterprise plan. Organizations that use custom roles have a second step: the Owner adds Claude Design [standalone] to each person's role. The standalone version closes on December 14, 2026.